**Drafting accrual journal entries at period end**

Each accrual in a period-end schedule needs a computed entry, a citation of its support and a journal entry (JE). The Month End Closer plugin in the Claude marketplace assigns this month-end task to its `accrual-schedule` skill. Nothing is posted by the skill: every JE it prepares stays a draft that goes to the controller for approval.